An asset class condition written in `rules.json` needs extra data before it can go into a Tres Finance `upsertRule` input. In the file it appears in a short form:

```json
"conditions": {
  "asset_class": [{"name": "Ethena", "verification_status": "verified"}]
}
```

Three values are added from `erp.assetClassNames`: an `id` written as `Name#verified` or `Name#unverified`, a `symbol`, and `isVerified`. The result is placed in `filters.assetClassNames`. This step from `conditions.asset_class` to the enriched filter belongs to the conversion performed by `tres-erp-rule-suggestions`, a skill in the TRES Finance plugin for Claude Code.